**Credentials for Deny Connector Request**

The Deny Connector Request endpoint of the Claude API (`POST /v1/organizations/connector_requests/{directory_connector_id}/deny`) accepts an Admin API key that has the `write:connector_requests` scope. With that key, the call denies every member waiting on one connector from the connector directory. The key alone is not enough: each request must also carry `anthropic-beta: ce-connectors-2026-09-16`, because the Connectors API is in beta. Only Claude Enterprise organizations have access. Claude Platform (Claude Console) organizations and organizations with HIPAA readiness enabled do not.